**Q: I have a recording of someone talking about their work, and I'd like help coming up with interview questions based on it. Is there an Anthropic example that does something like that?**

Yes. The Claude Cookbook has a Python notebook titled "Transcribe an audio file with Deepgram & use Anthropic to prepare interview questions!", published on April 10, 2024. It works in two stages. First, Deepgram, a speech-to-text service, transcribes a prerecorded audio file into text and the notebook saves the result as JSON. Second, the notebook pulls the transcript out of that JSON and sends it to Claude through the `anthropic` Python package, which returns a suggested set of interview questions based on what was said in the recording. To use it, you make a copy of the notebook in your own drive and run its cells in order.